**Q: Claude for government, we manage our own billing account. Steps to change seat allocations? Any delay?**

There's no delay, as the change takes effect immediately. A Primary Owner has to do it:

1. Open the Billing page in the organization admin portal and go to the **Seats** section, where a Primary Owner sees the billing account's seat pool.
2. Enter the number of seats you want for each tier.
3. Click **Save**.

Be aware that a save can be refused, so confirm that yours went through. These steps apply only when your organization manages the billing account, the funding pool that pays for organizations in your tenant. Where tenant administrators manage the account, you ask a tenant administrator to change the seats instead.